Before writing any code, a developer planning a jewelry catalog tool tries the idea by hand. He drags 35 ring photos into the chat window on claude.ai, a few of them 14 MB studio exports, and cannot get the whole set into one message.

Two limits on claude.ai explain it. A message holds at most 20 images, and each image can be at most 10 MB. For the manual test, he can split the 35 photos across two messages and shrink the studio exports to 10 MB or less.

The count of 20 per message belongs to claude.ai, so it shouldn't be copied into the product's design. A Claude API request takes up to 600 images, or 100 on models with a 200k-token context window, although a stricter per-image dimension limit applies once a request contains more than 20 images.